# Troubleshooting: An MCP Server Issues a Session ID to Some Clients but Not Others

**Symptom.** An HTTP server built on a multi-version Model Context Protocol (MCP) SDK generates session IDs for some clients and none for others. Code that looks up state by session ID has no key to use with the second group.

**Cause.** The two groups negotiated different protocol versions. SEP-2567 (created 2026-03-11, status Final) removes sessions and the `Mcp-Session-Id` header, and a server speaking the version it introduces must run without generating a session ID. An SDK that supports several protocol versions still contains the code path that generates IDs, because older versions need it. That path cannot be reached once the negotiated version is the one SEP-2567 introduces.

**Reproducing the behavior.** Turn on the SDK's stateless mode, which means that no session ID is generated. At the time SEP-2567 was written, all official SDKs apart from PHP had such a mode. A server on the TypeScript SDK enables it with this setting:

```typescript
sessionIdGenerator: undefined
```

**Fix.** Move session-scoped state to explicit handles, meaning identifiers that the server mints and the model passes between tool calls:

1. Replace the session-scoped state map with a map keyed by handle.
2. Add a `create_*` tool that returns a new handle.
3. Add the handle as a parameter to each stateful tool.

A server that still depends on session-scoped state stays on the older protocol version until this migration is finished. The current MCP specification governs if it differs from the accepted proposal.